**Curl one-liner to set a member back to a regular user?**

Just need something I can paste into a terminal.

**Answer:** Set `USER_ID` to the member's ID and `ANTHROPIC_API_KEY` to your key, then call the Claude API's Update User endpoint:

```bash
curl https://api.anthropic.com/v1/organizations/users/$USER_ID \
    -H 'Content-Type: application/json' \
    -H 'anthropic-version: 2026-10-21' \
    -H "Authorization: Bearer $ANTHROPIC_API_KEY" \
    -d '{"role": "user"}'
```

The endpoint's method is `POST`, the ID sits at the end of the path, and the JSON body names the new organization role. The value `user` is accepted by Console and API organizations as well as by Claude Enterprise organizations. The `anthropic-version` header is optional on this endpoint. A successful call returns an `OrganizationUser` object.